# Scenario: tidying up a plugin that a member no longer maintains

A member of a Claude Enterprise organization built a personal plugin and has moved on to other work. An administrator holding an Enterprise Admin API key wants to know which options the Plugins API offers.

**Taking over maintenance is refused.** Uploading to a member's plugin or personal marketplace, changing its served version (the version members receive), or setting its default all return `403`.

**Deleting is permitted.** The API allows removal of a member's plugin:

```
DELETE /v1/organizations/plugins/{plugin_id}
```

`DELETE` endpoints accept the `write:plugins` scope. If this call returns `403`, ownership is not the reason, and the key's scopes are the first thing to check, since a key missing the required scope gets `403`. A `401` is a different problem: the `x-api-key` header was left off, or the key is not recognized.

**The connection drops mid-delete.** After a lost response, a `500` or a `503`, the administrator sends the deletion again. If the first attempt succeeded, the repeat returns `404`, which counts as success provided that the IDs in the request are right. Removing an installation setting behaves the same way. Reads, validations, served-version changes, and setting an installation setting or marketplace default are safe to repeat. An upload is the case that needs checking first, because it might have been stored.

**A `404` on the very first attempt means something else.** The plugin may not exist, or the API may not be enabled for the organization, in which case the endpoints themselves read as nonexistent. An organization that is not Claude Enterprise sees neither outcome: it gets `400` with `this endpoint is not supported for this organization type`.